**Q: Am I right that Quality Supervisor's ship-or-don't check can be pointed at a test plan and not only at a milestone?**

Yes. The component is `assessing-release-readiness`, part of the Quality Supervisor plugin in the Claude marketplace, and it works on a Qase release scope. The listing gives three forms that the scope can take: a milestone, a test plan, or a set of runs.

For the chosen scope, it produces an evidence-backed go / no-go assessment, a judgment on whether the release should proceed. The listing says to use it when someone asks whether they are ready to ship, release, or cut a version.